**Q: I'm nervous that running a dream will overwrite the memory store my agent depends on. Will it?**

Not by default. In the Claude API's beta endpoint `POST /v1/dreams` (header `anthropic-beta: dreaming-2026-04-21`), which starts a job that reorganizes a memory store using past sessions, the optional `output_behavior` parameter decides where the result goes. Leaving it out is the same as sending this:

```json
"output_behavior": {"type": "create_new"}
```

With `create_new`, the dream writes to a new memory store, created in the dream's workspace, that begins as a copy of your input store. The input memory store itself isn't changed. A dream writes into the original only when you set `output_behavior` to `update_existing`.